`REVIEW.md`, the review instructions file for Claude Code's Code Review, can cap the number of 🟡 Nit comments that a single review posts. A cap keeps reviews actionable. Some `REVIEW.md` instructions need the root file on a protected default branch. This excerpt sets the cap at five:

```markdown
## Cap the nits

Report at most five Nits per review.
```